An AI agent can misuse permissions that it holds legitimately, and Anthropic's view is that traditional access controls will not stop it from doing so. Monitoring has a requirement to meet as well, because some attacks are designed to succeed by persistence instead of exploitation and must be accounted for. Both statements come from Anthropic's article "Zero Trust for AI agents," dated May 27, 2026.